# Troubleshooting: `/feedback` is disabled by your organization's policy (Claude Code)

**Symptom.** You type a feedback command at the Claude Code prompt, and a message appears instead of the feedback dialog:

```text
/feedback is disabled by your organization's policy. To report a bug, open an issue at https://github.com/anthropics/claude-code/issues. Issues are public, so leave out anything confidential.
```

The message names whichever command you typed. It can also appear as its first sentence alone.

**Meaning.** Product feedback is turned off. Despite the wording, two different situations produce this message.

| Cause | Commands that answer with the message | Duration |
| :- | :- | :- |
| Your organization's policy doesn't allow product feedback from Claude Code | `/feedback`, `/bug` and `/share` | While the policy disallows feedback |
| The feedback service refused a report you sent earlier | `/feedback` and `/bug` can | Seven days from the refusal, on this machine |

The second cause applies on every plan, including Pro and Max. One example of such a refusal is `Couldn't send feedback: Feedback has not been enabled for your organization.`

**Fix.**

1. To report a bug now, open an issue at https://github.com/anthropics/claude-code/issues. Anyone can read the issues there, so keep code, transcripts and anything else confidential out of the report.
2. If an earlier refusal is the cause, wait until the seven days have passed. Then send a report again to see whether the feedback service still refuses it.